```text
`fallbacks[{index}].model` '{entry}' duplicates an earlier entry in the fallback chain.
```

The Claude API returns this 400 `invalid_request_error` in server-side fallback, the beta that retries refused requests on the models listed in `fallbacks`. The check concerns the model that each entry resolves to, so the error fires whenever two entries resolve to one model. Delete either of the two entries and send the request again.